**Worked Example: Release Notes With and Without Linear Connected to Claude**

Anthropic used a release notes task to explain its directory of tools that connect to Claude, announced on July 14, 2025. The example compares two requests.

**The problem.** Anthropic argued that most AI interactions begin with the user explaining everything. Project details, deadlines, and tools get described over and over again, which the company compared to starting from scratch every time.

**Request one, with nothing connected.** The user asks Claude to "write release notes for our latest features." What comes back, in Anthropic's telling, is a helpful template.

**Setting up a connection.** Anthropic lists its recommended tools at claude.ai/directory and its featured tools at anthropic.com/partners/mcp. In the directory, a user clicks "Connect" to authenticate, or "Install" in the case of desktop extensions, and Claude gains access to that user's work context.

**Request two, with Linear connected.** The user now asks Claude to "write release notes for our latest sprint from Linear." Anthropic said that Claude pulls the actual Linear tickets and generates professional release notes that are ready to publish.

**What the example shows.** The two prompts are close in wording, and the difference lies in what Claude can reach. Anthropic's broader claim was that connected tools let Claude access the same tools, data, and context as the user. The company said this turns Claude from a helpful assistant into an informed AI collaborator, with more relevant responses and the ability to work directly in the user's tools.